**Checking an MCP OAuth credential stored in a Managed Agents vault**

A developer who has saved an OAuth credential for an MCP server in a vault (Anthropic-managed credential storage in the Claude Managed Agents beta) can have the API validate it. The request appends `mcp_oauth_validate` to the credential's address and uses `POST`, giving `POST /v1/vaults/{vault_id}/credentials/{credential_id}/mcp_oauth_validate`. Both the vault's ID and the credential's ID appear in the path. This validation call is named McpOauthValidate.